**Ending a poll loop when the queue runs out**

Some self-hosted workers in Claude Managed Agents (beta) should process whatever work is queued and then stop polling, instead of staying up for sessions that arrive later. The SDK's work poller, the helper that claims sessions from an environment's queue and hands them to your loop, has a setting for this choice. It is named `drain` in Python and TypeScript and `Drain` in Go. You set it on the poller created by `work.poller()` (Python), `new WorkPoller()` (TypeScript) or `environments.NewWorkPoller()` (Go).